How many of a call's tokens did Claude use to think, and how many output tokens did it report? After `client.messages.create` returns in Python, both answers are under `response.usage`. The output figure is `output_tokens`. The thinking figure sits one level deeper, and Anthropic's effort sweep substitutes 0 if the containing object is missing. That object is `output_tokens_details`, and the field inside it is `thinking_tokens`.

```python
output = response.usage.output_tokens
details = response.usage.output_tokens_details
thinking = details.thinking_tokens if details else 0
print(f"{output} output, {thinking} thinking")
```